A full paralog/ortholog/decoy panel, binding-dead mutants, full-length-target refolds and any MD are the costly ways of testing a designed binder, labelled A6, A7, A9 and A10 respectively in binder-gauntlet. That skill, published by Anthropic in the anthropics/life-sciences GitHub repository, says to save these four for the lead designs and run them before the final pick, while cheaper checks are used at every selection or refinement round.